**Closing a personal Claude account that has no matching organization account**

Say your personal Claude account uses a Gmail address while your Team or Enterprise organization uses your work address. Opening Settings > Account in the organization account won't let you close the Gmail one, because Close your personal account depends on both accounts sharing an email address. The same setting is out of reach for anyone who belongs to no organization. In either case, sign in to the personal account directly and follow the Delete your Claude account process.